**My MCP tool already checks status codes with `if` statements. Why does Claude still get a useless error when the API goes down?**

An `if` statement needs something to inspect, and when an API doesn't respond, your tool has no response to check. The library that makes the call raises its own exception instead. In version 2 of the MCP Python SDK, `ToolError` is the exception that delivers your error message to Claude, and the library's exception isn't one. Claude therefore gets no explanation. For a room-booking tool named `find_available_rooms`, the whole message is:

```plaintext
Error executing tool find_available_rooms
```

Keep your `if` checks for problems that show up in a response, such as a 404 for an unknown room ID. For a missing response, catch the library's exception and raise a `ToolError` in its place.